**Create Workspace as a one-request route to EFS**

Create Workspace, in the Claude Admin API, produces a workspace with your Google Cloud Storage bucket already attached when it carries the Enterprise Frontier Safeguards (EFS, beta) settings, shown here in Python form:

```python
inference_data_privacy={
    "safeguards_storage": {
        "type": "external",
        "external_storage_id": "estrg_01SDCCSbTxrXDpWc1phhtcfK",
    },
    "human_review": {"type": "disabled"},
},
```

The new workspace uses EFS, including in an organization that has Legacy Zero Data Retention (ZDR). A `workspace_created_incomplete` result means the workspace exists, so the request must not be sent again.